**I assumed `listSessions()` with no arguments only looks at the current folder. Why am I seeing sessions from other projects?**

That assumption is wrong. In the TypeScript Agent SDK, `listSessions()` narrows its results to one directory only when you pass `options.dir`. The option is `undefined` by default, and without it the function returns sessions across all projects. To restrict the list to one project, name that project's directory explicitly.

A second option, `options.limit`, sets the maximum number of sessions that come back. It is also `undefined` unless you supply a number. Both together look like this:

```typescript
import { listSessions } from "@anthropic-ai/claude-agent-sdk";

const sessions = await listSessions({ dir: "/path/to/project", limit: 10 });
```